Quitting at the first text-only reply would discard a test run that's still in progress. With async tools on the Claude Messages API, an ended turn is normal while slow calls marked `"status": "running"` continue. The application keeps the reply in its history, waits for a call to finish, and sends the outcome in the following request. In Anthropic's Python loop, only a wait that yields nothing ends the program:

```python
late_results = take_finished(MAX_IDLE_SECONDS)  # final results of finished calls
if not late_results:
    return
```

The ceiling on that wait is the idle limit, `MAX_IDLE_SECONDS`, set to 1800.